A research assistant is setting up live capture of Zoom interviews for a linguistics lab. The first connection to Zoom works and the second one is open, but he doesn't know what to send first or where to state his audio preferences.

The partner-built Zoom plugin in anthropics/knowledge-work-plugins covers this in its RTMS connection architecture reference. On the Zoom RTMS media connection, the WebSocket that carries meeting data, the client begins with a Media Handshake Request, msg_type 3. That request includes `media_params`. Media configuration, meaning audio and video parameters like codec, resolution and fps, is this connection's job.

The media server answers with a Media Handshake Response, msg_type 4. These numbers differ from the signaling handshake, which uses msg_type 1 and 2. Both handshakes require an HMAC-SHA256 signature. After msg_type 4, he sends Client Ready (msg_type 7) on the signaling socket.